**What `disableSideloadFlags` leaves open for MCP servers**

`disableSideloadFlags` is a managed Claude Code setting, available from v2.1.193, that rejects startup flags including `--mcp-config`. It does not cover every way of adding an MCP server. Users can still run `claude mcp add` or supply a `.mcp.json` file while the key is `true`. Administrators who want control over individual servers should set `allowedMcpServers` as well, which allowlists the MCP servers that users can add.